The owner of a twelve-person packaging supplier sells only to other companies. Leads slip away, follow-ups happen late, and his two salespeople complain about typing in records. While browsing the Claude marketplace he sees the name Salesflare and wonders what kind of product it is and whether it suits a firm of his size.

Salesflare's Claude marketplace listing describes it as "a simple yet powerful CRM for small and medium-sized B2B businesses". A CRM is a customer relationship management system, and B2B means business-to-business. According to the listing, Salesflare helps teams track leads automatically, follow up consistently, manage visual sales pipelines, collaborate on customer relationships and reduce manual CRM admin. These are the listing's own claims about the product. His company falls within the stated audience, and three of the five listed benefits match his complaints.